`caller`, a field on client `tool_use` blocks under the Claude API's programmatic tool calling, identifies the `code_execution` block whose code issued the call. Such a response can resemble a mixed one, where a server tool is deferred until your client tools finish, but the meaning differs. The call came from code running in the `code_execution` tool rather than from Claude directly, and that code has already started. It is paused, so your `tool_result` blocks resume the execution and do not launch a deferred tool.